To find abandoned Claude projects, an engineering manager named Henrik sorts them by last-modified date and flags anything older than ninety days. A team objects that one flagged project saw messages this very morning.

His dates come from the Claude Compliance API's "Get project details" endpoint, `GET /v1/compliance/apps/projects/{project_id}`, which returns two date-time fields: `created_at` for when the project was created and `updated_at` for its last update. The complaint concerns a project with `is_coordinated` set to true, meaning that its conversations are remote sessions. For such a project, `updated_at` moves only when the project's own record changes, and a message in one of its sessions leaves the value untouched. Henrik should read `is_coordinated` first and stop treating an old `updated_at` as a sign of inactivity when that flag is true.